The branding guidelines for Claude Managed Agents (beta) set a general rule alongside their lists of allowed and disallowed names: a partner's product should maintain its own branding. It should not appear to be Claude Code, Claude Cowork or any other Anthropic product. The rule is broader than the two named products, since it covers everything else that Anthropic offers as a product.